**I'm adding a control panel for Claude Managed Agents workflow runs, with "cancel run", "stop thread" and "archive thread" buttons. Which can I wire up directly?**

While the run is open, none of them. A workflow run is one execution of an agent-written workflow (dynamic workflows, beta), and your client's control over it is narrow:

* **Cancel run:** no event you send ends a run. A `user.message` can ask the agent to stop it, and archiving the session can end it, although that request might return 400 while a run is open.
* **Stop thread:** a run's thread can't be stopped by its ID.
* **Archive thread:** this isn't allowed while the run is open. The server archives a run's threads itself.